**Adding `session.thread_status_terminated` to the handler**

`session.thread_status_terminated` marks the end of a thread, such as a subagent's, in a Claude Managed Agents session. The Python reference client for async tools doesn't watch for it, and that leaves a known gap. After reconnecting, the client replays the session history and can start a tool call made by a subagent whose thread has terminated in the meantime. A client that also tracks this event type can recognize such calls and drop them instead of starting them.